Mariana builds an agent that books freight shipments. She has one check before tool calls, a second script that trims fetched resources, and a third that rewrites prompts. Each was written differently, and she wonders whether anyone is working on a common way to step into an agent's context and check or change it.

The group to follow is the MCP Interceptors Working Group, a working group of the Model Context Protocol (MCP). Its mission is to standardize how context operations are intercepted, validated, and transformed at key points in the agentic lifecycle. Context operations include MCP's tool invocations, resource access, prompt handling, sampling, and elicitation, plus anything else that shapes agent context, such as LLM completions. The group's charter of 2026-04-21 listed its proposal, SEP-1763, as Draft, so Mariana can track the work but should not treat it as an accepted standard.